**Once billing is linked in Gumloop, I assume my Anthropic commitment and credits cover everything, subscription included?**

Not everything. Linked billing is a beta feature of Gumloop, an AI agent platform. It lets a customer whose Claude Platform organization is billed directly by Anthropic link that organization in Gumloop, after which Anthropic bills the Claude usage there. For that usage you have two ways to pay: use an existing Anthropic commitment, or pay as you go. Gumloop's Claude Marketplace listing sets two limits. Some credits can't be used, and any subscription that Gumloop charges is billed separately from the Claude usage.